**Reference table: platform coverage of the append-only betas for preserved thinking**

An *append-only form* lets a Claude application make a change without rewriting what it already sent, so earlier thinking blocks stay valid. Two newer betas supply such a form for history shapes that otherwise lack one: on-demand compaction (`compact-2026-09-04`) and defining a tool inside a message (`inline-tools-2026-09-15`). By-reference tool changes mid-conversation (`mid-conversation-tool-changes-2026-07-01`) are shown alongside them.

| Platform | Compaction with kept-turn thinking valid | Inline tool definitions | By-reference tool changes |
|---|---|---|---|
| Claude API | Yes | Yes | Yes |
| Claude Platform on AWS | Yes | Yes | Yes |
| Microsoft Foundry | Yes | Yes | Yes |
| Claude Models on Google Cloud (Anthropic managed) | Not listed | Yes | Yes |
| Google Cloud Vertex AI | Yes | Not listed | Yes |
| Claude in Amazon Bedrock (`bedrock-mantle`) | Yes | Not listed | Yes |

Three notes apply when reading the table.

1. A "Yes" in the compaction column describes the platform and does not cover every model on it. The models differ by platform, so regard the form as unavailable for any model that the docs do not list there. Claude Fable 5.2, Claude Mythos 5.2 and Claude Mythos 5.1 on Amazon Bedrock are examples.
2. By-reference changes are documented on six platforms and inline definitions on four. The additional two are Vertex AI and Claude in Amazon Bedrock.
3. Where a beta is unavailable, the shape it would have covered has no append-only form. Measure the effect on preserved thinking and decide whether to accept it, or freeze the content and replay it unchanged.